**My worry with an AI-built review process is that it paraphrases our ratings or adds its own criteria, and then calibration is a mess. How do I prevent that?**

State in the prompt what the skill must not make up. When you ask Claude Cowork to build a /manager-review skill, the reusable review process your managers run, include this instruction:

```
It should quote our rating definitions verbatim and never invent criteria that aren't in the framework.
```

That line keeps the skill anchored to the document in your working folder, the folder on your machine that holds the framework, rating definitions and template and that Claude can access through the Claude desktop app. With managers working from the same quoted definitions, calibration compares like with like.